# Briefing: 1M context reaches general availability for Claude Opus 4.6 and Sonnet 4.6

**What happened.** Anthropic announced that the 1M-token context window had become generally available for Claude Opus 4.6 and Claude Sonnet 4.6 on the Claude Platform. The context window is the amount of material, measured in tokens, that a model can hold in view at once. Both models included the full million tokens at standard pricing, with no long-context premium.

**What it cost at announcement.** Standard pricing covered the entire window:

- Claude Opus 4.6: $5/$25 per million tokens
- Claude Sonnet 4.6: $3/$15 per million tokens

Anthropic applied no multiplier for length. In its own illustration, "a 900K-token request is billed at the same per-token rate as a 9K one."

**Throughput.** Rate limits followed the same principle as prices. Full rate limits applied at every context length, so an account's standard throughput held across the whole window.

**Where it was offered.** On the day of the announcement, developers could use 1M context natively on the Claude Platform and through three cloud services: Amazon Bedrock, Google Cloud's Vertex AI, and Microsoft Foundry.

**Summary.** For these two models, neither the per-token price nor the account's rate limits changed as a request grew toward one million tokens. Anthropic summarized the pricing side as "One price, full context window."